**Runbook: opening a migrated US-only Claude workspace to global routing**

*Use this when* your organization once opted out of global routing, your data residency requirements have since changed, and you want global routing for better performance and availability.

*Starting state.* The old opt-out applied to the whole organization and held every request to US-based infrastructure. Claude Platform converted it automatically into two workspace settings:

- `allowed_inference_geos: ["us"]`, the geos that the workspace may use
- `default_inference_geo: "us"`, the geo used when a request omits `inference_geo`

If you want to stay US-only, stop here. The migration needs no code changes, requests made with the workspace's keys keep running on US-based infrastructure, and pricing for legacy models is unaffected.

*Steps in the Claude Console.*

1. Open `platform.claude.com/data-controls/residency` and select the workspace.
2. Under **Inference geo**, add `"global"` in the **Allowed** menu.
3. Choose `"global"` in the **Default** menu.
4. Click **Save**, then **Confirm**.

With the Admin API, place both fields in the `data_residency` object of an Update Workspace request:

```json
{
  "data_residency": {
    "allowed_inference_geos": ["us", "global"],
    "default_inference_geo": "global"
  }
}
```

*Effect.* These workspace controls govern all keys in the workspace. They are one of two mechanisms that replaced the opt-out; the other is the per-request `inference_geo` parameter, set to `"us"` or `"global"` on each call. Because `"us"` remains allowed above, individual requests to Claude 4.6 and later models can still ask for it, at 1.1x the standard rate. Global routing is billed at standard pricing.